**Q: When a member live-shares a connector on an artifact, can I see in the Compliance API exactly which calls they approved?**

You can see how many, but not which. The `claude_artifact_connector_share_created` activity from `GET /v1/compliance/activities` is recorded when a member turns on Live sharing for a connector (an MCP server) on an artifact, and it carries these fields:

- `claude_artifact_id`: the tagged ID of the artifact the connector was shared on.
- `mcp_server_id`: the tagged ID of the member's connector that was shared.
- `approved_call_count`: the number of distinct connector calls the member approved in this share.

The calls themselves are left out of the record. An `approved_call_count` of 3 tells you that three distinct calls were approved and nothing about what they are.